**For years I've started the assistant turn with `{` to force JSON out of Claude. On `claude-opus-5-6` that's a 400. What replaces it?**

Use structured outputs, which give you guaranteed, schema-validated JSON from Claude. Your old technique is a prefill: text in a final `assistant` message that Claude continues. The Messages API accepts a prefill only on Claude 4.5 and earlier models that aren't retired on your platform, and it returns a 400 error on all other models.

End `messages` with a `user` message and let structured outputs make the response follow your schema. An `enum` in the schema also limits a value to fixed options, apart from capitalization on Claude 5.5 and earlier models. Don't combine the two approaches: on Claude 4.5 and earlier models, a prefill plus `output_config.format` returns a 400 error.